**`{ drop: 'the reason' }` in `prompt.submit`**

`{ drop: 'the reason' }` is the value a Claude Code mod's `prompt.submit` hook returns to stop a prompt from being sent. The hook returns it without calling `next`, the function that passes the prompt on. The user gets the text back in the prompt input and sees `Prompt dropped by a hook:` followed by the reason. A `drop` returned after `next(e)` has let the prompt through makes the hook fail.

```javascript
return { drop: 'the reason' }
```